# Worked example: one disease project across several Claude Science plugins

A researcher has turned on Claude Science, the set of plugins in Claude, and wants to study a disease using public data. Each stage of the project maps to a plugin.

**Stage 1: background.** The Drug research plugin builds a dossier on a disease or condition. It covers ChEMBL, ClinicalTrials.gov, Drugs@FDA, Open Targets, PubMed, and openFDA. The openFDA coverage includes drug labels, adverse event reports, recalls, shortages, and the National Drug Code Directory.

**Stage 2: data.** For omics data, the Omics datasets plugin covers ArrayExpress, GEO, MetaboLights, MGnify, and PRIDE. If the dataset is on Zenodo, the plugin named **Claude Science** downloads it.

**Stage 3: cells.** The Single cell plugin combines and annotates cells with scvi-tools. It also covers CZ CELLxGENE CellGuide and GTEx Portal.

**Stage 4: pathways.** The Pathways plugin covers Complex Portal, IntAct, Reactome, and STRING.

**Stage 5: a GPU model.** The researcher wants to run scGPT. One route is to connect their own compute with an NVIDIA GPU, where Claude can run AlphaFold2, Boltz-2, DiffDock-L, ESM-2, Borzoi, scGPT, and other models. The second route is a cloud GPU service's connector, which lets Claude use that outside service to run those six named models. The service bills the researcher for that use.

**Stage 6: results and funding.** The **Claude Science** plugin runs code on the data, makes figures, finds and checks papers, and reads long PDFs. It also finds US federal funding opportunities on Grants.gov.